The strip profile/business overview creation Skill in Claude for Financial Services creates concise 1-2 page company summaries for pitch books and buyer lists, with key metrics and investment highlights. Its key outputs are a professional company profile presentation with an executive summary, a business overview document with key metrics and positioning, and an investment thesis summary with growth drivers and risks. Suggested data sources are FactSet/CapIQ/Daloopa for public company fundamentals and PitchBook for private company fundamentals and developments. The Skill is in research preview, with access through a waitlist.